**During a traffic spike, some of my agents' MCP calls failed and then recovered within about a minute, with no change on my side. We use `wag` credentials. Any idea why?**

One cause that fits is the grant signing limit. For workload authorization grants, in beta in Claude Managed Agents, Anthropic caps how many grants it signs for your organization each minute. A grant is the short-lived JSON Web Token that Anthropic exchanges for an access token.

If your organization exceeds the cap, calls that need a new access token fail until the next minute. A new token is needed the first time a call requires one, when the current token nears expiry, or when the server returns a 401. To try again, send the session another message.